Say a development workspace on Claude Platform should send fewer requests per minute than the organization allows, or use fewer input tokens or output tokens per minute. In the Claude Console, go to `platform.claude.com/spending/rate-limits`, select the development workspace from the **Workspace** dropdown, and press **Edit** beside the model in question. The values entered there are that workspace's rate limits.